**Is it true that Claude Code on the web has `/memory` now, but not in every session? Also, copying a long conversation sometimes drops messages for me.**

True: version 2.1.348 added `/memory` to some cloud sessions of Claude Code on the web, not all of them. In those sessions, the command shows the `CLAUDE.md` files that the session loaded.

The same release addressed your copying problem with a Copy conversation button. It was added to some cloud and Remote Control sessions, and it is offered when copying a long conversation misses some messages.